**`TOLERANCE_SECONDS = 300` in Inference hooks verification**

`TOLERANCE_SECONDS` is the constant in a Python verifier that caps how far a request's signing time may sit from the AI security server's clock: 300 seconds, or 5 minutes, ahead or behind. The signing time is the `webhook-timestamp` header, Unix seconds written as a decimal string. A larger gap means a replay or disagreeing clocks, and the request must be rejected. Inference hooks, where this server returns verdicts to Anthropic, are for Claude Enterprise organizations only.

```python
TOLERANCE_SECONDS = 300

signed_at = int(timestamp)
if abs(time.time() - signed_at) > TOLERANCE_SECONDS:
    return False
```